**Q: My cleanup script counts on Skill deletion failing while versions still exist, as a kind of safety net. Is that OK in the current PHP SDK?**

No, that safety net is gone. Since version 0.45.0 of the Anthropic PHP SDK (2026-08-31), this call deletes a Skill together with all of its versions:

```php
$deleted = $client->beta->skills->delete($skillID);
```

Before 0.45.0, the call was refused while any version existed. If you want to protect Skills that still have versions, your script has to make that check itself before calling `delete()`.

The return type changed as well. The method now returns `Anthropic\Beta\Skills\BetaDeletedSkill`, which replaced `SkillDeleteResponse`, so update imports and type hints that use the old class.